A gateway that allocates cost by accounting tag can receive those tags on each request that the Claude for Office add-in sends to `gateway_url`. The add-in forwards the headers without interpreting them, except that it drops reserved ones: anything matching `anthropic-*`, `x-amz-*` or `x-goog-*`, plus `Cookie`, `User-Agent`, `Content-Length`, `Host`, `Content-Type`, `x-api-key` and `Authorization`. On a direct cloud connection the setting has no effect, as it applies solely to gateway deployments. The admin's bootstrap endpoint supplies the headers per user through `inference_headers`.

```json
"inference_headers": { "x-application-id": "app123" }
```